**Q: After users leave a call in my Zoom UI Toolkit app, old interface state seems to hang around, and some of the UI looks off. What should I check first?**

Check teardown and CSS. The UI Toolkit preflight runbook in the partner-built Zoom plugin (anthropics/knowledge-work-plugins) groups both under "Confirm CSS and Lifecycle." First, make sure the toolkit CSS is loaded; the runbook's decision tree names missing CSS as one cause of a partially broken UI. Second, call `closeSession`/`destroy` on teardown, which the runbook recommends to avoid stale UI state. One of its quick probes confirms the result: closing the session should clean up the container without errors.